**Q: How do I make the Claude API summarize automatically once a chat gets big? Can I trigger it at 20K tokens?**

Use threshold compaction, a beta feature, but 20K is too low: 50,000 tokens is the lowest threshold the API accepts. Send the `compact-2026-01-12` beta with a `compact_20260112` edit. In the Python SDK, where `request` holds your usual model, `max_tokens`, system prompt and messages:

```python
response = client.beta.messages.create(
    **request,
    betas=["compact-2026-01-12"],
    context_management={"edits": [{
        "type": "compact_20260112",
        "trigger": {"type": "input_tokens", "value": 50000},
    }]},
)
```

Expect one slow turn. The request that crosses the threshold writes the summary of the earlier turns first and only then answers, so the person on that turn waits for both steps.